**Q: Where's the on/off switch for letting a Claude Managed Agents agent write its own workflows? Using Go.**

The switch is in the agent's configuration. The feature is called dynamic workflows, part of the Claude Managed Agents beta, and it lets an agent write programs that run many agents and start runs of those programs. You enable or disable it through the `workflows` setting, which sits inside the agent's `multiagent` block.

In the Go SDK both names are capitalized: look for `Workflows` within `Multiagent`. The C# SDK uses the same capitalized spellings, `Workflows` and `Multiagent`. The one setting works in both directions, so it is also the place to go when you want to turn dynamic workflows off for an agent.